The Get Invite endpoint of the Claude API (`GET /v1/organizations/invites/{invite_id}`) has an example 200 response with ten top-level fields: `id`, `accepted_at`, `created_by`, `email`, `expires_at`, `invited_at`, `rbac_group_ids`, `role`, `status` and `type`. Together they make up the example `OrganizationInvite` object for the organization invite that was requested by ID. In that example, `created_by` is a nested object, `rbac_group_ids` is an array, and the other eight values are strings.